**Procurement needs three lines on Enterprise Frontier Safeguards: release status, contract, and cost. What do I tell them?**

**Status:** Enterprise Frontier Safeguards (EFS) on Claude Platform is in beta.

**Contract:** It is available under your company's agreement with Anthropic, such as the Internal use only terms, the Commercial Terms of Service (https://www.anthropic.com/legal/commercial-terms) and the Service Specific Terms (https://www.anthropic.com/legal/service-specific-terms).

**Cost:** Anthropic doesn't charge for EFS itself. The spending lands with your cloud provider, which hosts the storage bucket and encryption key that you add during setup. The provider bills you for storage, reads, writes and key operations, plus any network transfer that applies. Procurement should expect no EFS fee from Anthropic and some usage charges on the cloud bill.